A wrong answer compounds the longer an agent keeps working, which makes complex, long-running tasks the hardest place for agents to earn trust. Three things decide that trust: the way agents are deployed, the access they have and the results they return. This account comes from Anthropic's case study on Atlassian, in which Atlassian's Head of AI, Sherif Mansour, named scale, complexity and trust as seemingly the three biggest themes that keep recurring.